**How to gather test cases for an enterprise agent**

These steps follow Anthropic's guidance in "Don't let infrastructure slow down your agent build" (December 14, 2026).

**Plan to evaluate before launch.** Run evals on realistic data, using the gateway and runtime that the agent will use in production. The results supply target outcomes and a bar for iterating on the agent's specification, which is called "hillclimbing."

**Start small.** Anthropic's "Demystifying evals for AI agents" says 20 to 50 simple tasks drawn from real failures is a great start, and the December article says that advice still holds. As models have improved, however, production agents have become more complex, and their test cases have too.

**Expect a data bottleneck.** An expert can't write a strong test case without realistic data, and that data is often unavailable. The operations team has to label cases by hand. Because labeling competes with running the business, it gets postponed while the finished agent waits to be evaluated.

**Agree on a schema with the experts.** A test case schema improvised for the first five cases often has to be redone. Give the team an approved channel for submitting cases in the agreed format, and make tests from historical data and handwritten expert cases conform to one coherent test set.

**Ask experts to react to cases.** Expert judgment is the main dependency for evals. Experts can rarely state years of career judgment on request, yet they can look at a specific case, read the agent's conclusion and say what is wrong. An observability platform supports this: it keeps every transcript with the versions that produced it, and experts can review them during evaluations or in production.